A veterinary-software vendor on Claude Enterprise has a ticket with two requests on it. The infrastructure group wants to watch Claude Code and Cowork activity arrive in its own monitoring stack while people work. A product manager wants to read last Tuesday's Cowork session from start to finish. The assigned developer wonders whether these are the same integration.

Two overlapping tools answer these different needs. Cowork's OpenTelemetry (OTEL) logging and Claude Code monitoring stream per-event telemetry, as activity occurs, to infrastructure that the company runs, which suits the live view. The Compliance API session endpoints let the company retrieve retained per-session transcripts from Anthropic afterward, which suits the request to read a past session. For those transcripts, the developer authenticates with a Compliance Access Key carrying `read:compliance_user_data` and uses the local session endpoints (users' machines) or the remote session endpoints (Cowork in the cloud).